**Only on this computer (Claude Code Desktop)**

**Only on this computer** is a switch in Claude Code Desktop's **New scheduled task** dialog, on the **General** tab under **Advanced settings**. Turned on, it makes the scheduled task run on the user's machine in a local folder. The switch can be unavailable when the task has a repository, a GitHub event trigger or an API trigger, since these make it a cloud scheduled task. Clearing them is the fix.